A consultant has written a module for the Anthropic SDK for Rust herself, but she knows of another firm's patent that relates to part of it. What must she tell the project? Section 5, Original Creation, of the project's Individual Contributor License Agreement v2.2 contains two representations. First, she represents that each of her Contributions is her original creation; submissions on behalf of others are handled by section 7. Second, she represents that her submissions include complete details of any third-party license or other restriction, including but not limited to related patents and trademarks, that is associated with any part of her Contributions and of which she is personally aware. Since she knows of this patent, its complete details belong in her submission.